**`requiredMinimumVersion`, `cleanupPeriodDays`, and `allowedProviders`**

`requiredMinimumVersion`, `cleanupPeriodDays`, and `allowedProviders` are Claude Code settings for which the Enterprise Admin Console has no place. They need managed settings on the computer, so an organization that can't do without one keeps managed settings beside the console. Pasting them into the JSON on the console's **Claude Code** page doesn't help, because Claude Code ignores anything in that JSON that isn't on the list of settings it supports there.